A nightly job at a travel agency shelves agent notes for trips that have ended. One night the network dropped midway, and Hana, the engineer on call, couldn't tell which requests had gone through. Her first idea was to keep a separate spreadsheet of finished IDs so that the job never touched the same one twice.

That bookkeeping isn't needed for repeats. The notes live in memory stores, the named containers for agent memories in the Claude API (beta), and the job calls `POST /v1/memory_stores/{memory_store_id}/archive`. When the store named in the path is already archived, the endpoint returns it unchanged. Hana can rerun the job over the whole list, and stores handled before the outage come back as they were.

The list itself still has to be right, since archiving a store that is active can't be undone.